**Recognizing the unexplained EBADF resume failure on older Claude Code versions**

On Windows, a transcript can open normally and then fail to read, and Claude Code releases earlier than v2.1.282 said nothing about why. With `-p`, the output was just raw system text like `Failed to resume session: EBADF: bad file descriptor, read`. With `claude --resume <session-id>`, output stopped at `Failed to resume session <session-id>`. Version 2.1.282 and later describe that same failure as `Windows reported an error (EBADF) when Claude Code read this session's transcript file`.